Consider a Claude Platform billing member who was manually given a role in a Staging workspace and reached Production only through the organization role. If that person becomes an organization developer or user, Staging stays accessible and Production does not, because manually assigned roles survive. The same rule applies to a former admin. Automatic access to all workspaces belongs to the organization admin and billing roles: it arrives with promotion into them and ends with demotion out of them.